**Q: The Small Business plugin says skills pause before taking action. So report-pack must stop for my approval between building the report and pulling the business snapshot, correct?**

It doesn't. The report-pack skill in Anthropic's Small Business plugin places no approval gate between its `report-builder` step, which makes the report pack, and its `business-pulse` step, which adds the context snapshot. Both steps are read-only. Nothing is sent, posted, or written to a ledger, so the owner has nothing to approve between them. The gate that does exist comes earlier: a brand-new pack gets one confirmation of its spec from the owner before it runs, while a pack with a saved definition skips that confirmation.